**Sending `/greet` doesn't run my plugin's skill**

*My plugin `my-plugin` has a skill named `greet`. I thought I could just send `/greet` as the prompt in the Claude Agent SDK, but it isn't working.*

The plugin's name is missing from your prompt. Skills that come from plugins are automatically namespaced with the plugin name to avoid conflicts, so the form for invoking one directly is `/plugin-name:skill-name`. For you, that's `/my-plugin:greet`:

```typescript
import { query } from "@anthropic-ai/claude-agent-sdk";

for await (const message of query({
  prompt: "/my-plugin:greet",
  options: {
    plugins: [{ type: "local", path: "./my-plugin" }]
  }
})) {
  if (message.type === "assistant") {
    console.log(message.message.content);
  }
}
```

The Python SDK uses the same prompt string. If the namespaced form fails too, see whether the skill is in the init message's `skills` list.